**Undoing an agent's file edits from a terminal**

Suppose your Claude Agent SDK program ran with file checkpointing on, saved its session ID and a checkpoint UUID (the restore point created by a prompt that starts a turn), and then finished. You can restore the tracked files without writing SDK code that calls the rewind method, because the Claude Code CLI also performs rewinds. This route has one prerequisite: Claude Code must be installed, since the installation supplies the `claude` executable that you run.

```bash
CLAUDE_CODE_ENABLE_SDK_FILE_CHECKPOINTING=true claude -p --resume <session-id> --rewind-files <checkpoint-uuid>
```